**Decision guide: choosing a verdict under Section 9 of the Acme Insurance manual**

Acme Insurance is an invented insurer whose policy manual fills the system prompt of desk_agent, the eval behind the latency cookbook in the anthropics/claude-cookbooks repository. Section 9, "Desk Settlement Procedure (Live Calls)", runs through the deductible (9.6), towing and rental (9.7), amounts (9.8) and the fraud score (9.9) before reaching the verdict (9.10). Ask these questions in order and stop at the first yes.

1. **Did step 9.1, 9.2 or 9.3 end the claim?** These cover coverage in force, exclusions and which coverage responds. The verdict is DENY, and the amount reported is 0.
2. **Is the fraud score 6 or more, or has any section 5.2 trigger been met?** The verdict is FRAUD, meaning an SIU referral with no payment (5.3), and the amount reported is 0.
3. **Is the score 3 to 5?** The verdict is SUPERVISOR, reporting the amount payable.
4. **Is gross indemnity above the handling adjuster's indemnity authority (6.1)?** The verdict is again SUPERVISOR with the amount payable.
5. **None of these?** The verdict is APPROVE with the amount payable.

For question 2, only two mandatory triggers can be decided from a desk file. The first is the Watch List trigger. The second is the theft or fire total loss trigger, which covers any theft or fire loss that step 9.5 tests as a total loss with the 9.5 ACV above $25,000. The owner-give-up trigger concerns only a stolen vehicle that has been recovered. A repossession notice alone adds 1 point as the financial distress indicator and does not trigger a referral by that route.

An amount payable of $0 is not a denial; such a claim remains APPROVE or SUPERVISOR.